A `git status` at a pane's first fetch and the repeated fetches of an unrequested open are two reads that Claude Code's built-in diff panel does not make. The `git status` takes the place of the change time that the built-in uses to date a moved file. The repeats occur when an open nobody asked for fetched once and did not open the pane. Both come from the diff mod, the `/diff` plugin, which touches the working tree only when fetching changes before a pane opens or for an open pane after a landed edit or a shell command that ran.